An agent using a gym's class-booking tools gets back the single word "failed" whenever a request goes wrong, and it has no clue what to try next. The developer who maintains those tools wants to know what the reply should say instead.

Anthropic's mcp-builder skill, found in the anthropics/skills GitHub repository, guides the creation of MCP (Model Context Protocol) servers, which let LLMs interact with external services through tools. Among its design principles is Actionable Error Messages: "Error messages should guide agents toward solutions with specific suggestions and next steps."

The reader of the message is the agent, and the purpose is to move it toward a solution. The developer would replace the bare "failed" with text that offers a specific suggestion, such as which input to change, and states the next step to take.